**Color and themes in the small-business plugin's house style**

Anthropic's small-business plugin, part of the knowledge-work-plugins repository, gives its HTML pages one visual system, defined in `small-business/shared/artifact-style.md`. An artifact here is a page that a skill produces for the business owner, and its colors come from tokens, which are named CSS variables such as `--paper`, `--line` and `--accent`.

Every artifact has to work in both light and dark themes, and the file fixes a three-part structure for that. The light values sit on bare `:root`. The dark values sit in a `prefers-color-scheme` media query guarded by `:not([data-theme="light"])`. A third block, `:root[data-theme="dark"]`, repeats the same values. With all three in place, an explicit toggle wins in either direction.

That structure depends on a second rule. Components read their colors from the tokens, and a literal hex value never appears in a component rule. The status pill shows the pattern:

```css
.status--good { background: var(--good-soft); color: var(--good); }
```

Because nothing is hard-coded at the component level, one override point, either the brand colors or the dark-mode block, recolors the whole page correctly.

The file's prohibitions protect the same system. A skill may not invent its own palette, since a one-off look defeats the point of a house style. Heroes, illustrations and marketing copy are out as well, because the pages are "operating tools, not pitches." Dark mode may not be skipped: much of the guide exists to prevent a page that is unreadable in the other theme. The guide also warns against assuming that the clipboard API works. The sandbox can block it, so a skill should test it and ship the fallback.